# How the Replace IP Allowlist endpoint works

An IP allowlist is an organization's list of accepted network address ranges. In the Claude API, `POST /v1/organizations/ip_allowlist` replaces that list with a new one in a single atomic write. The call describes the whole list, so any range missing from the request is removed. Enforcement is separate: a replace neither turns it on nor turns it off.

The IP Allowlist API is in beta. Claude Enterprise and Claude Console organizations can use it, while organizations managed through a cloud provider cannot.

Two body parameters make up a request. The first, `ip_ranges`, is an array of strings naming every range the list should hold. Each string is an IPv4 or IPv6 range in CIDR notation or a single address. Ranges come back normalized, so `10.0.0.5/24` is returned as `10.0.0.0/24`. Listing the same network twice produces the 400 error `ip_allowlist_duplicate_range`.

The second, `ip_ranges_version`, is the version string from the read or replace on which the change is based. If the list has changed since then and the request would change it, the API saves nothing and answers `409` with `ip_allowlist_version_mismatch`. The caller then reads the list again, reapplies the edit and sends the new version.

Success returns a `BetaIPAllowlist` object, as in this example:

```json
{
  "enforcement": {
    "admin_access": {
      "type": "any_address"
    },
    "type": "enabled"
  },
  "ip_ranges": [
    "192.0.2.0/24",
    "2001:db8::/48"
  ],
  "ip_ranges_version": "308c1d686d21b8f5ba8ad995ce27a5c68ffb2278b0979e6446406b4fdb02a5ae",
  "type": "ip_allowlist"
}
```

A further replace can be based on the `ip_ranges_version` in this response.